Claude Opus 5.6 and Claude Sonnet 5.6 use a tool use system prompt of 285 tokens when `tool_choice` is `auto` or `none`. Claude Opus 5.5 and Claude Sonnet 5.5 use 286 tokens under the same settings. The Claude API adds this prompt automatically to enable tool use, and these counts assume that the request provides at least one tool.